A self-hosted worker in Claude Managed Agents (beta) delivers its tool results as session events. When the worker runs inside a `limited` cloud sandbox, those deliveries are session event calls made from the sandbox, and they fail under the rule for such calls. The error is 400 for credentials from the session's organization and 400 or 403 for another organization, arriving in stages from December 14, 2026.